# Study card: three additions in Claude Code 2.1.287 and what each asks of you

Claude Code 2.1.287 was released on October 1, 2026. Three of its additions are easy to confuse in terms of who has to act.

**Claude Mods**
- What it added: the ability for plugins to modify deeper behavior in Claude Code.
- Who it matters to: plugin authors, and anyone who turns on a mod.

**You should know**
- What it added: a built-in mod that runs a side agent beside the session. The side agent flags things that you or Claude might otherwise miss.
- Conditions: first-party sessions with telemetry on.
- Action: enable it with the command below.

```
/plugin enable cc-plugin-you-should-know@builtin
```

**`prompt_text`**
- What it added: a second field on the OpenTelemetry `user_prompt` event that holds a copy of `prompt`.
- Why: some backends nest dotted keys, and the copy was added for them.
- Warning: wherever `prompt` is dropped or masked, `prompt_text` needs to be dropped or masked too, because it carries the same content.

**Self-check**
1. Which feature let plugins change deeper Claude Code behavior? Claude Mods.
2. Which mod has a side agent watch the session? "You should know".
3. A pipeline masks `prompt` on `user_prompt` events. What else should it mask from 2.1.287 on? `prompt_text`.